**Shortlisting note: Claude Opus 5.6 or Claude Sonnet 5.6 for an oral-history archive**

A museum wants a thematic index of 600,000 words of interview transcripts and has shortlisted two models.

**What separates them.** Among the headline specifications, price does. Claude Opus 5.6 costs $4 per million input tokens and $20 per million output tokens; Claude Sonnet 5.6 costs half as much, at $2 and $10. Both have a 1M-token context window, a 128K max output on the synchronous Messages API, and a reliable knowledge cutoff of Oct 2026. Both run adaptive thinking, in which the model decides how much to think, always on, with effort defaulting to `medium` on the Claude API.

**Whether the archive fits.** An early estimate assumed about 750k words per 1M tokens. That ratio applies to models that predate the current tokenizer, which was introduced with Claude Opus 4.7. On the current tokenizer, 1M tokens holds roughly 555k words, or 2.5M Unicode characters, so 600,000 words needs at least two requests. The legacy Claude Haiku 4.5, whose 200K-token window is roughly 150k words, would need about four before counting any instructions.

**Whether the index can exceed 128K tokens.** The `output-300k-2026-03-24` beta header raises the output limit to 300k tokens, but only on the Message Batches API and only for named models. Version numbers matter here: Claude Opus 5.5 and Claude Sonnet 5.5 are named, while the 5.6 versions are not. The others are Claude Opus 5, Opus 4.8, Opus 4.7, Opus 4.6, Sonnet 5, Sonnet 4.6 and Haiku 5.5.